An administrator at a design agency switches the Artifact tool on for everyone through managed settings, the organization-wide configuration for Claude Code. One project team reports that the tool is still unavailable, and redeploying the policy changes nothing.

The likely cause is an off value in some other settings file. On Claude Code v2.1.242 or later, either of these is honored from any scope, even against a managed `enableArtifact` of `true`:

```json
{ "enableArtifact": false }
```

```json
{ "disableArtifact": true }
```

With such a value in place, nothing turns the Artifact tool back on. The administrator can ask the team to run `/status` to see the loaded files, then look for either key in `~/.claude/settings.json`, `.claude/settings.json` and `.claude/settings.local.json`.